Which steps of a trial forecast deserve the words in a shortened report part depends on where the uncertainty lies. Claude is handed a ranking of that uncertainty, filled in at the `{{load_bearing}}` placeholder, and the steps whose parameters top the ranking are the load-bearing ones. The instruction to "allocate the words by load" comes from `condense_part.md`, a prompt template of the Clinical Trial Forecast skill in Anthropic's GitHub repository anthropics/life-sciences.